**Questions and answers about "What's new in Claude Code" (Code w/ Claude 2026)**

*Which Code w/ Claude 2026 session summarizes what's new in Claude Code?*
The session is called "What's new in Claude Code". It is listed on claude.com as a session of Code w/ Claude 2026.

*How much time does the session take?*
Anthropic describes it as a twenty-minute summary.

*Does it cover only the list of things that were released?*
No. What shipped is one of three topics that the description names. The session also covers why Anthropic built what it shipped, and how to get started.

*Whose reasoning does the session present?*
It presents Anthropic's. The description uses the phrase "why we built it", which refers to the company's own reasons for the work.

*Is there anything in it for someone who wants to try the new work?*
According to the description, there is. After "what shipped" and "why we built it", the last topic that Anthropic lists for the twenty minutes is "how to get started".